Something looks wrong on Olga's cost dashboard: the agent clearly wrote a long reply, yet her chart shows zero output tokens. She reads usage from the streamed message that carries the reply text.

The Claude Cookbook notebook "Hosting your agent" (May 22, 2026) showed the same pattern. In the run after the Docker container restart, using `claude-sonnet-4-6`, the Claude Agent SDK `AssistantMessage` holding the agent's answer listed `"output_tokens": 0` in its `usage`. The `ResultMessage`, the run summary sent just before `event: done`, listed `"output_tokens": 447` and also gave the run's cost as `"total_cost_usd": 0.028029`.

Olga should point her dashboard at the message whose `type` is `ResultMessage` and take the output token count from its `usage` object, with the cost from `total_cost_usd`.